**My handler just got `external_storage.failed` from Anthropic. What do I call next?**

Acknowledge first: return a `2xx` to the delivery, then look the bucket up through the Admin API. The same steps apply to `external_storage.recovered`. Both are organization webhook events (beta, Claude API) about a bucket you use as customer-owned storage, which the API calls External Storage. The event's `data.id` is the bucket ID to put in the path:

```
GET /v1/organizations/external_storage/{external_storage_id}
anthropic-beta: efs-2026-10-01
```

Authenticate with either an Admin API key or an access token carrying the `org:admin` scope. Don't leave off the `efs-2026-10-01` beta header, because this request requires it.